**Q: When a Claude for Manufacturing page "attaches the NCR," the file gets uploaded somewhere, correct?**

No, nothing is uploaded anywhere. On the plugin's command-center pages (Sales, Quality, Operations and Supply Chain), attachments are references. "Attaches the NCR" means the page carries the identifier of the NCR, the nonconformance write-up, plus enough of its content to be useful. A reader can then use that identifier to find the full record. The rule comes from the plugin's shared `command-center.md` file, which was written partly because wording like "attaches the NCR and the 8D" read literally as a write into an external system.